**How to prepare a move from Claude Mythos 5.1 to Claude Mythos 5.2**

Claude Mythos 5.2 is the current Mythos model. A team still running Claude Mythos 5.1, which requires verification through one of Anthropic's verification programs, can gather what it needs for a migration proposal in four steps.

1. **Confirm where the old model stands.** Open https://platform.claude.com/docs/en/about-claude/model-deprecations. The "Model deprecations" page shows a lifecycle status for each Claude model, Mythos 5.1 among them. Mythos 5.1 is Active (verification required), with retirement not sooner than September 1, 2027.

2. **Find every place the model is named.** Search your code and configuration for `claude-mythos-5-1`. That string is the full ID on the Claude API, Microsoft Foundry and both Google Cloud offerings, and it also appears inside the Amazon Bedrock IDs `anthropic.claude-mythos-5-1` and `global.anthropic.claude-mythos-5-1`. Before choosing replacements, read https://platform.claude.com/docs/en/about-claude/models/model-ids-and-versions. Titled "Model IDs and versioning", it describes pinned snapshots, aliases and model IDs.

3. **Recompute the cost.** Your baseline on Mythos 5.1 is $10 / MTok for input, $50 / MTok for output and $0.25 / MTok for cache reads, where MTok means a million tokens. Take the figures for the target model from https://platform.claude.com/docs/en/about-claude/pricing. That full price list includes prompt caching rates and batch discounts along with base prices. Cache read pricing depends on the model, so copy the rate for the exact model you are pricing.

4. **Read what changes.** The guide at https://platform.claude.com/docs/en/models/fable-5-2/migration-guide#migrating-from-claude-mythos-5-1-to-claude-mythos-5-2 describes the differences when moving from Mythos 5.1 to Mythos 5.2.